**A "load more" button for Message Batches, built in Python**

A dashboard that shows Message Batches on demand should fetch another page only when the user asks. The automatic loop of the Anthropic Python SDK keeps fetching pages as it iterates, so finer control comes from the page itself:

```python
first_page = client.messages.batches.list(limit=20)

if first_page.has_next_page():
    next_page = first_page.get_next_page()
    print(len(next_page.data))
```

This version is synchronous; async code puts `await` before the list call and the fetch of the next page. The methods are `.has_next_page()` and `.get_next_page()`, with `.next_page_info()` showing the details the next fetch will use.